Outreach in a sell-side process can go out in waves. The first calls go to 5-10 proven acquirers with the highest strategic fit and a clear rationale. A second wave reaches 10-15 buyers with a good but less obvious fit. Another 10-20 possible but lower-probability buyers are approached only if the process needs broadening. These groups are Tier 1, Tier 2 and Tier 3 in the prioritization step of buyer-list, a skill from the Investment Banking plugin in Anthropic's anthropics/financial-services repository.